Priya runs operations at a logistics firm on a Team plan. She sat down to set up Claude in Slack with a list of her own logins for Google Drive and BigQuery, expecting to be asked for them. The setup screens ended without a single question about those tools.

Nothing was missed. Claude Tag, which is Claude working in a team's Slack channels on Team and Enterprise plans, doesn't ask for the team's other tools during setup. Access to them is given after launch, on the Claude Tag admin page at claude.ai's Organization settings › Products › Claude Tag.

Priya's personal logins aren't what it needs, either. In those tools Claude Tag works with its own account, so when a dispatcher tags it in a channel, it acts as itself and not as the dispatcher.